Telling a cheaper Claude model to ask for help whenever a task is too hard runs into a circular problem. Spotting the hard cases takes the same judgment that the model lacks, which is the reason a frontier model was added in the first place. The trigger has to come from somewhere else, and it has to be inexpensive. In the advisor pattern, where a cheaper executor runs the loop and consults a frontier Claude model, that trigger is the cheap gating signal.